Devraj reviews developer tooling for a small game studio. A programmer has asked to add a plugin that keeps specifications, tests and code matched, and Devraj wants a full inventory of its parts before he agrees, including whether anything runs on the programmer's machine.

The plugin is SpecSheriff, from the Claude marketplace, and its listing names three groups of contents. One component, named Specsheriff, is marked "Runs on your computer," which answers his question about local execution. There are seven skills: spec, spec-adopt, spec-doctor, spec-init, spec-remove, spec-review and spec-settings. There are also three hooks, pieces that run at set moments: PostToolUse, PreToolUse and SessionStart. Devraj's inventory for SpecSheriff comes to one local component, seven skills and three hooks, eleven items in all.